**Protecting Claude's reasoning from edits**

If a developer could rewrite the reasoning that Claude produced, the edited text might steer the model in unsafe directions. Extended thinking in the Claude API guards against this. Along with the reasoning text, the thinking block of the assistant message carries a cryptographic token whose job is to confirm that the text is unchanged, which blocks tampering. That token is known as the signature.